**Next steps after outreach-composer**

Once an outreach-composer sequence is approved, queued or drafted, and logged, the skill points to three related skills in Anthropic's small-business plugin. `crm-autopilot` ("update the CRM") is the natural next step and keeps the next-step queue current as replies come in. `speed-to-lead` ("leads are going cold") catches responses fast. `lead-finder` ("find me customers") helps when the list runs dry. Claude is told to offer at most three and to skip any offer the owner already declined that session.